Claude, the AI assistant made by Anthropic, counts coding among its greatest strengths. Its coding assistance covers three activities: writing code, debugging code and explaining code. The help is not limited to one language, as Claude works across multiple programming languages, drawing on its strong performance on real-world coding tasks.